Removing the CloudFormation stack isn't the end of the cleanup, since its Amazon S3 bucket and KMS key survive the deletion. Delete the unused bucket as well, along with any failed stack bearing the name from the Claude Console dialog's command, and then deploy with that command and the dialog's file. For Enterprise Frontier Safeguards (beta) storage, this repair fits one case: you altered `RoleDigest`, and the stack that deployed successfully was created at your first deploy for this bucket, as **Created time** on **Stack info** shows.